# Four mistaken beliefs about speeding up a Claude API application

**"Anything to do with caching saves money."** Pre-warming, a longer cache duration and keep-alives all relate to caching, and each adds cost. They are paid levers, latency changes with a price, and that price is compared with today's cost per task before they are measured.

**"A benchmark is only a test, so it costs nothing."** A timed run against the Claude API is billed as real usage. It needs approval first, and the run to recommend is the cheapest one able to answer the question. A team that would rather spend nothing on timing can keep going with estimates.

**"The credential already in the terminal is the right one."** Inside a Claude Code session, the shell may carry Claude Code's own API credential variable and base URL. The values for a billed test come from the application's config or code. When the run is unattended and the code does not settle which credential and base URL the application uses, the run should not take place.

**"If the task finishes sooner, every wait improved."** Latency measures can move in opposite directions. A change may reduce the whole task's time while lengthening the time to first visible output, which is the delay before the first text or tool call appears. If users watch that second measure, its owner can set a worst acceptable value. Without one, the assumption is that it stays no worse than today.